**Q: Our MCP client secret lives in an env file in our repo. That's fine since it isn't in the code itself, isn't it?**

No, an environment file checked into version control is as off-limits as source code. In the OAuth Client Credentials extension for the Model Context Protocol (MCP), a client secret is long-lived, and a leaked one lets an attacker silently authenticate as your application until it is rotated. Four practices reduce that risk:

- Store secrets in a secrets manager.
- Rotate them on a regular schedule, and immediately after any suspected compromise.
- Scope credentials to the minimum permissions required.
- Prefer JWT assertions (tokens signed with the client's private key) when possible, since they are short-lived and don't require transmitting the signing key.